An online bike shop generates price quotes as JSON for its storefront to render. The model is supposed to call the shop's own stock lookup tool first, but some quotes arrive with no lookup having been made. The requests go to Claude Haiku 5.5 with `thinking: {"type": "disabled"}`.

With thinking off, Claude Haiku 5.5 can skip a tool call that it needs when the output is JSON. On the Claude API, requests that pair JSON output with your own tools should use adaptive thinking.

The developer has two ways to select it. She can drop the `thinking` field from the request, or send the adaptive type explicitly:

```json
{"thinking": {"type": "adaptive"}}
```

She makes this change on the quote requests, because they combine JSON output with the stock tool.